Human review on every output is the condition that Anthropic attaches to running an AI pilot in real studies and submissions instead of a sandbox. Once the pilot is live, a weekly look at adoption, efficiency and quality figures surfaces friction early enough to correct. These steps fall in the second month, Days 31–60, which the 90-day roadmap in the Enterprise AI Transformation Guide for Life Sciences calls "Prove."